Which permission should an access request name? A developer at a port operator must file one before applying for Anthropic's safeguards program for a berth-scheduling assistant, and the team has not yet chosen between AWS and Google Cloud.

For Enterprise Frontier Safeguards (EFS, in beta), the answer differs by platform. On Claude Models on Google Cloud (Anthropic managed), she needs `roles/claude.admin` on the Google Cloud project whose Claude organization applies, which lets her open the Console from Google Cloud. On Claude Platform on AWS, she needs the Admin role in the Claude Console, selected when signing in from the AWS Console. Either way, she also needs the Organization Admin role in each Claude organization that the company already linked in the Verification Portal, Anthropic's site for applying to programs.